A researcher tuning a model to judge security alerts assumes that letting it reason for longer can only improve its verdicts. Semgrep's testing found otherwise, in what Anthropic's case study calls a counterintuitive discovery about model configuration. The cybersecurity company reported: "We found that giving Claude more tokens for 'thinking' actually made it overly cautious about security issues, becoming too conservative in its assessments." Tokens are the units of text a model processes, so more thinking tokens means more room to reason. The result came from Semgrep's own benchmarking of security tasks, and Semgrep uses insights like it to fine-tune Claude's parameters for those tasks. The quotation gives no model version; Claude 3.7 Sonnet is the only one the case study names.